A translation bureau's agent fetches glossaries from a vendor. Ordinary requests to the vendor's host worked until the developer edited the allow list to add a port number for a new endpoint. Now only that endpoint is reachable.

In self-hosted Claude Managed Agents, `egress.allowed_hostnames` (environment variable `CMA_EGRESS__ALLOWED_HOSTNAMES`) lists the exact public hostnames that sandboxes can reach through the egress gateway. Ports follow two rules:

- An entry with no port, such as `api.example.com`, allows port 443 for `https` URLs and port 80 for `http` URLs.
- An entry with a port, such as `api.example.com:8443`, allows that port alone.

Changing the bare entry into one ending in `:8443` therefore dropped ports 443 and 80, so the list has to cover the ordinary port again. The setting has no default, and it works only with `egress.gateway_enabled: true`. Without that, the server doesn't start.